**Is mounting GitHub repos in Claude Managed Agents out of beta for some models? And can I use it anywhere besides Anthropic's own API?**

GitHub access in Claude Managed Agents has beta status on every model, with no exceptions, so choosing a model such as `claude-opus-5-6` or `claude-sonnet-5-6` does not change that. As for platforms, it is offered in three places: the Claude API, Claude Platform on AWS, and Claude Models on Google Cloud (Anthropic managed). The status is beta on each of the three. GitHub access here covers mounting a repository in a session's sandbox and connecting to the GitHub MCP server to make pull requests. It requires the `managed-agents-2026-04-01` beta header.